An IT coordinator at a small architecture firm is writing setup notes for colleagues who want Claude beside their project files in VS Code. His draft has three steps: add the editor extension, install a separate command-line program for it to run on, and log in. He worries that the middle step will lose the staff who have never opened a terminal.

He can delete that step. The Claude Code extension for VS Code ships with its own copy of Claude Code for the chat panel, so signing in is the only thing left once the extension is installed. His notes shrink to this: install the extension in VS Code 1.94.0 or later, open a file, click the orange starburst Claude icon at the top right of the editor, and sign in if the chat panel shows a sign-in screen.